**`displayName`, `latestVersionID` and `SkillVersion` in beta Skills (PHP SDK)**

`BetaSkill`, the Skill object of the beta Skills service in the Anthropic PHP SDK, has used `displayName` and `latestVersionID` since version 0.45.0 (2026-08-31). They replaced `displayTitle` and `latestVersion`, and the `create()` parameter changed to `displayName` as well. Skill versions became `Anthropic\Beta\Skills\Versions\SkillVersion` and `DeletedSkillVersion`, replacing the `Version*Response` classes. A `SkillVersion` is addressed by its `skver_…` `id`, and its Unix-timestamp `version` property was removed.

```php
// $skill is an Anthropic\Beta\Skills\BetaSkill
echo $skill->displayName;
echo $skill->latestVersionID;
```